The Similarweb plugin for Claude lists 22 tools on its Claude marketplace page, and every tool name begins with "get-". The word after that prefix shows what the tool covers: websites, pages, segments or apps. Examples from each group are get-websites-traffic-sources, get-pages-popular-pages-agg, get-segments-traffic-and-engagement and get-app-app-store-rank. Three of the website tools use the singular form "get-website-", such as get-website-content-subdomains-agg.